**What brand discovery leaves out**

A search across several platforms can return the same content twice, or match the word "brand" in a product name that has nothing to do with brand guidelines. Both are removed: duplicates once the content has been captured from another platform, and clearly irrelevant results like the product-name match. A ranked score under 0.1 also removes an item. Together these three conditions form the Exclude decision in the triage criteria of discover-brand, the brand discovery skill in Brand Voice, which Tribe AI built as a plugin for Claude Cowork.